**Claude API material in Build with Claude**

The Build with Claude collection on Claude Academy includes Claude API material that starts from the first API call. It is meant to work even for people whose only experience with Claude has been in chat, so earlier use of the API is not assumed. The collection is at academy.claude.com/collections/build-with-claude and also covers Claude Code and agents.